**Briefing: coding a bill versus paying it in the ap-processor skill**

*Background.* The ap-processor skill belongs to Anthropic's small-business plugin, in the GitHub repository anthropics/knowledge-work-plugins. Its reference file coding_rules.md explains how to assign each vendor bill to the right account, class and job. Several of its rules concern whether money should go out, or how much a vendor is owed.

*Recurring bills.* Rent, insurance and the phone bill code themselves reliably, and the rules say they should. They do not approve themselves for payment. In the file's words, "Recurrence is evidence about the account code, not consent to spend."

*Changed amounts.* Claude is told to flag any recurring bill whose amount moved more than 10% from the prior period. Such a change is often the only visible sign of a rate increase the owner never agreed to.

*Card charges.* A charge that comes from Ramp or Expensify has already been paid. Claude should code it and should not stage a payment, because paying it a second time is a real duplicate payment.

*Credit memos.* A credit memo from a vendor is recorded as a negative bill against that same vendor. It is never netted silently into an unrelated invoice.

*Scope.* Anthropic states that the plugin assists with small business workflows but does not provide financial, tax, legal or HR advice, and that the owner should review all outputs before use.